**Q: The Maven file for trying Claude from Java is full of numbers: 4.0.0, 1.0-SNAPSHOT, 25, 3.27.0. Which one is Anthropic's SDK version?**

It's 3.27.0, attached to the only dependency, `com.anthropic:anthropic-java`. The others describe different things. `4.0.0` is the `modelVersion`, `1.0-SNAPSHOT` is the version of your own project (`com.example:quickstart`), and `25` is the `maven.compiler.release` setting. The file also sets the source encoding to UTF-8.

Here is the Claude API quickstart's `pom.xml`:

```xml
<project xmlns="http://maven.apache.org/POM/4.0.0">
  <modelVersion>4.0.0</modelVersion>
  <groupId>com.example</groupId>
  <artifactId>quickstart</artifactId>
  <version>1.0-SNAPSHOT</version>
  <properties>
    <maven.compiler.release>25</maven.compiler.release>
    <project.build.sourceEncoding>UTF-8</project.build.sourceEncoding>
  </properties>
  <dependencies>
    <dependency>
      <groupId>com.anthropic</groupId>
      <artifactId>anthropic-java</artifactId>
      <version>3.27.0</version>
    </dependency>
  </dependencies>
</project>
```

It requires JDK 25 or later, and the current SDK version is listed on Maven Central.